Leaving out even one required element makes a DMCA notice defective, according to the notes of a skill in Anthropic's ip-legal plugin. The warning covers both documents the skill drafts: takedown notices under §512(c)(3) and counter-notices under §512(g)(3). For this reason both provisions are labeled element-by-element statutes. The skill is `/ip-legal:takedown`, found in the anthropics/claude-for-legal repository on GitHub.